**Q: My agent is built on the Claude Agent SDK. Do I need to rework anything for the prefix check 400 errors on Claude Fable 5.2?**

No. The prefix check is the API's test of whether the `system` prompt, `tools`, or earlier messages changed before a thinking block, and failing it returns a 400 on Claude Fable 5.2 and Claude Mythos 5.2. That change has no effect on you when one of these builds your requests:

- Claude Code
- claude.ai
- Claude Managed Agents
- the Claude Agent SDK

The people who need to review their history handling are those whose own code assembles the requests sent to the Claude API.